**Q: A coworker told me `/code-review` from the Code Review Plugin is just there when you use Claude Code. Is that true?**

Your coworker's account matches the plugin's README. It says the Code Review Plugin is included in the Claude Code repository and that the `/code-review` command is automatically available when using Claude Code. The plugin, which reviews pull requests with parallel agents, also has a folder at `plugins/code-review` in Anthropic's claude-plugins-official repository. To use the command you still need a Git repository with GitHub integration and the GitHub CLI (`gh`) installed and authenticated.